**Enterprise Frontier Safeguards and control of the Compliance API toggle**

In the ordinary case, one control governs the Claude Compliance API in both directions: the **Compliance API** toggle used at setup turns it on, and the same toggle turns it off. Switching it off has a lasting cost, because activity and transcripts that go uncaptured in the meantime cannot be recovered afterward.

Claude Console organizations with Enterprise Frontier Safeguards (EFS) are an exception. Two features, Safety Cases and Access Transparency, need the Compliance API, so such an organization has no self-service way to disable it. For a linked Claude Console organization that has accepted the EFS and Enterprise Data Controls terms, the toggle on the Compliance page of the Claude Console appears locked on.

The general behavior of Access Transparency illustrates the dependence. In an organization enrolled in it, the events continue to be recorded when the Compliance API is off, yet they cannot be read. They become available through the Activity Feed, the API's list of activity events, only after the Compliance API is on again.

The exception also holds across the organization hierarchy. A Claude Enterprise tenant has a single parent organization, and the workload organizations under it are called linked organizations. When the parent disables its Compliance API, each linked Claude Console organization with EFS keeps the API on. Asking the parent's owner to flip the parent toggle therefore does not turn it off for that linked organization.

The route for any organization that cannot turn off the Compliance API runs through Anthropic: the request goes to the organization's Anthropic account team or to Anthropic support at https://support.claude.com.